**Q: The citations in these privacy-legal DPA reviews carry a lot of bracketed labels. Why so many, and can they be tidied into a single tag?**

The dpa-review skill in Anthropic's claude-for-legal repository says never to strip or collapse them. Each label records where a citation came from. Tool-retrieved citations keep their source tag, which is `[Westlaw]`, `[Commission / regulator site]` or the MCP tool name. Anything found by web search stays `[web search — verify]`, and citations supplied by the user stay `[user provided]`. Model-knowledge citations get one of three tiers (`[settled]`, `[verify]` or `[verify-pinpoint]`) in place of one blanket "verify" tag. The skill's rationale is that tiering surfaces the real verification work, because "a reader who verifies everything verifies nothing."